A developer at a translation agency, Tomasz, is drafting a long system prompt for his glossary-building agent on the Claude API. Half of it pleads with the agent to look at its old notes first and to expect to be cut off mid-job.

With the Claude API's memory tool, `memory_20250818`, he doesn't have to write those basics himself. The tool lets an agent keep notes in a persistent `/memories` directory, and it auto-injects a system prompt that sets two things: a check-memory-first protocol and an assume-interruption mindset. The injected text includes: "ALWAYS VIEW YOUR MEMORY DIRECTORY BEFORE DOING ANYTHING ELSE... Your context window might be reset at any moment".

That prompt handles the basic mechanics only. Tomasz can spend his own system prompt on what gets saved, for example: "Only write down information relevant to <topic> in your memory system", with his glossary subject filled in.